# Decision guide: where an `access_policies` array goes

An admin has finished an `access_policies` array for the Claude Office add-in, a JSON list of statements that allow or deny features such as `web_search` or `file.upload`. The claude-for-msft-365-install plugin offers several ways to deliver configuration, and two of them suit this value.

**Before choosing, confirm the contents.** The plugin's access-policies command directs Claude to present the array to the admin as a table covering effect, action, resource and identifiers, and to do so before it generates anything.

**Are you configuring the add-in through its manifest?** Put the array there. Claude hands it to the plugin's manifest command, which generates the customized add-in manifest XML, under the key `access_policies`.

**Do you use per-user bootstrap?** Bootstrap is an endpoint that the admin hosts and points the add-in at for per-user MCP servers, skills or dynamic config. It accepts the same array. The difference is one of format: in the bootstrap configuration the array is written as a native JSON value, not as a string.

**Were you planning to use per-user extension attributes?** They are the wrong place for this value, for two reasons. Anthropic's Entra app carries eight keys as extension attrs, and `access_policies` is not among them. An attr is also capped at 256 characters, and an array with more than one statement soon grows past that limit.

| Channel | Suitable for `access_policies`? |
|---|---|
| Manifest | Yes, as the `access_policies` key |
| Bootstrap | Yes, as a native JSON value |
| Extension attrs | No |